**Four assumptions to drop when reading Compliance API chat messages**

Each assumption below concerns Get chat messages, the Compliance API endpoint through which a Claude Enterprise organization reads a single claude.ai chat. Every message in its response can list attachments and outputs in arrays named `files`, `generated_files` and `artifacts`.

**"An assistant message's timestamp shows when Claude began to answer."**
It shows the opposite end. For the assistant, `created_at` is the moment Claude finished generating the message. For the user, it is the moment of sending.

**"Every listed item is downloaded by its `id`."**
That holds for entries in `files` and `generated_files`: the `id` goes to the content endpoint that matches the array. Artifacts are versioned documents, and their content endpoint is given the `version_id`. For the entry below, the value to pass is the second one:

```json
{
  "id": "claude_artifact_01HqRsTuVwXyZa2BcDeFgH4J",
  "version_id": "claude_artifact_version_01KmNpQrSt3UvWxYz5AbCdEfG",
  "title": "Dashboard Requirements Draft",
  "artifact_type": "text/markdown"
}
```

**"A Research report that isn't in `artifacts` wasn't returned."**
Reports from Claude's Research feature can be missing from that array while still being present in the response. Look in the message's `content`, which holds the report's text instead.

**"Any artifact that Claude creates in a chat is listed on one of its messages."**
Code artifacts are the exception. Their IDs begin with `cart_`, and they do not appear in `artifacts`. A different endpoint, List code artifacts, returns them, with one limit: its results don't identify the chat that a given code artifact came from.